Deep links in Claude Code use the `claude-cli://` scheme, and a query can pre-fill a prompt:

```
claude-cli://open?q=…
```

Version 2.1.85 let these queries run up to 5,000 characters and added a "scroll to review" warning for long pre-filled prompts. Since version 2.1.84, the links open in the user's preferred terminal instead of whichever terminal happens to be first in the detection list.